**Webex for Claude: an overview**

Webex for Claude is a listing in the Claude marketplace. The product behind it is called the Webex Suite MCP, and the listing describes it as giving secure access to a user's Webex meetings, messages and Vidcast content directly inside Claude. Vidcast is the video part of that scope, covering a user's own videos, videos shared with them and org-wide videos.

On setup, the listing states that everything works securely through the user's existing Webex account. It says that no new logins are needed and that no extra setup is required.

Users reach their Webex content by asking in ordinary language. The example prompts on the listing span all three areas. A question about the calendar reads "What meetings do I have this week?", and a request for a recap reads "Summarise my last team meeting." Messaging is shown with "Find all my unread messages for today", while the Vidcast examples include "Find Vidcast videos about the new product onboarding."

The listing also names the tools that the Webex Suite MCP provides. There are 21 in total, and their prefixes divide them into two groups. Five begin with `vidcast-` and concern Vidcast video. The other sixteen begin with `webex-`.